**Invoiced billing: the two-part definition**

"Invoiced billing" describes how an app owner's organization pays Anthropic. It has two parts: Anthropic sends the organization invoices for its API usage, and the organization doesn't purchase prepaid credits. The term matters in Linked billing, the beta Claude Platform OAuth feature in which customers link their organizations to a developer's app, because apps from these organizations are published and changed under different rules once testing is over. For example, Anthropic doesn't review them.